**Q: Am I right that `prompts/06-post-parity.md` in the Claude Code Migration Kit was added because of a gap found during testing?**

Yes. Run 2, the C → Rust port of tinyexpr on 2026-06-11, exposed two related gaps, according to the kit's RUN-NOTES.md. Step 6 had no defined done-gate, so nothing stated when that step was finished. BUG(port) markers also had no post-parity process. These markers flag defects in the original code that the port reproduces bug-for-bug, to be fixed only after parity is reached. The kit then defined a done-gate for Step 6 and added `prompts/06-post-parity.md`.